**Pins that Claude Code's startup model checks skip on Amazon Bedrock**

The startup model checks in Claude Code on Amazon Bedrock normally verify model access at launch and can prompt you to update an older pin, but they leave three kinds of pin alone:

* A pin in the `env` block of managed settings.
* On v2.1.354 or later, a pin in the `env` block of project settings, local settings, or settings passed with `--settings`.
* A pin that points to an application inference profile ARN, because your administrator manages it.